**Courtesy request on us, using the customer's token?**

*We want to comp a customer one call. I kept their access token and set `bill_to: "self"`, assuming that overrides the payer. Got a 400.*

That combination is refused. In Claude Platform linked billing (beta), the Claude API returns `400 invalid_request_error` with no error code when a request uses a customer's access token and sets `bill_to: "self"`. Send anything that you pay for as your app's operator service account. That option doesn't exist for an organization that Anthropic has limited to billing customers, since it can't pay for requests.

A related mistake yields the same 400: using one customer's access token while naming a different user profile. With a customer's token, name only that customer's profile.